**claude.com/.well-known/sail**

The file at `claude.com/.well-known/sail` holds an entry named `Claude-Agent`, and the IP addresses under that entry are the ones Claude's hosted browser uses. The list can change over time, so a copy saved once may stop matching the browser's current addresses. A separate Anthropic support article explains how Anthropic-hosted browsers identify themselves when they browse the web on a user's behalf.